**Q: Are the individual steps in a `/process-doc` SOP just a numbered list of one-line instructions? That's what I'd expect.**

They have more structure than that. In the standard operating procedure (SOP) template of the `/process-doc` skill, part of Anthropic's Operations plugin, the Detailed Steps section gives each step a number, a name and four fields. Who is the role, When is the trigger or timing, How holds the detailed instructions, and Output is what the step produces:

```markdown
#### Step 1: [Name]
- **Who**: [Role]
- **When**: [Trigger or timing]
- **How**: [Detailed instructions]
- **Output**: [What this step produces]
```

Step 2 is marked in the template as following the same format.